A help desk technician gets a ticket: a marketing specialist can't use memory in Claude, while her colleague in another department can. He wants a checklist instead of guesswork.

On Claude Enterprise plans with custom roles, feature access follows a four-level precedence chain, and the most restrictive level wins:

1. Platform-level overrides: features that Anthropic force-enables or force-disables under the contract.
2. Organization-level setting: the toggle an Owner or Primary Owner sets for everyone.
3. Custom role permissions: with the feature enabled for the organization, any one of the member's custom roles can grant it.
4. User-level setting: the member may have disabled it in her own settings.

He can work down the list until he finds the level that blocks it. Custom roles only count if her role is "Custom." The chain applies to capabilities such as memory, not to admin permissions.